**Weak assertions for Agent Skill evals**

A weak assertion is a check on an Agent Skill's output that fails to do its job in an eval, and it comes in two forms. The vague form, such as `"The output is good"`, gives the grader too little to grade. The brittle form, such as `"The output uses exactly the phrase 'Total Revenue: $X'"`, demands one wording, so a correct output that is phrased differently would fail.